`/access-policies` is a command in the Claude for Microsoft 365 Install plugin. It builds the `access_policies` value for the Claude Office add-in. The plugin's listing on claude.com describes that value as "the granular, IAM-shaped way to allow or deny add-in features", where IAM stands for identity and access management. The command name uses a hyphen, while the value it builds uses an underscore.